**Q: My manager is nervous that an always-on Claude in our incident channel will burn tokens around the clock. How does Anthropic's oncall-kit deal with that?**

The kit acknowledges that standing work, meaning the routines that run on a schedule or a trigger, is where agent token spend lives, and it is built to keep that spend low. Its `templates/routines.md` file names four design choices:

- The handoff runs weekly.
- The alert-watch routine is event-driven. It costs nothing when nothing fires, and alert storms are batched into one triage.
- There are no fast-polling items.
- Verification after a fix is three bounded checks, not a polling loop.

As a result, the kit estimates that a quiet week costs roughly one handoff, an order-of-magnitude anchor that it says to check by measuring during your pilot.